**What does Pacific Community Ventures hope to gain from putting Claude into its underwriting?**

Speed, more time in communities and a competitive edge, according to Bulbul Gupta, CEO of Pacific Community Ventures (PCV). In the Claude case study she said of the planned underwriting co-pilot: "What we're hoping is that this helps us speed up the decisions to get to yes." She hoped it would let the underwriting team spend more time building trust, doing outreach and turning maybes into yeses, which would help PCV deploy affordable capital faster. Gupta called this "a rare competitive advantage our field needs to compete with much larger venture backed fintechs who offer higher rates." These were hopes, since the co-pilot was still in early development.